**Refactoring exercise: unpacking an overloaded system prompt**

A developer's first agent in Claude Managed Agents (beta) put everything into one `system` string: a persona, today's bug to fix, a summary of the agent's purpose, an owner tag, and pages of domain background. Each piece has a better home in the agent, the reusable configuration that sessions run on.

| Piece of the original prompt | Where it belongs |
| --- | --- |
| Persona and behavior | `system` (`system_` in Ruby, `System` in C# and Go) |
| Today's bug to fix | a user message, which describes the work to be done |
| What the agent does | `description` |
| Owner tag | `metadata`, arbitrary key-value pairs for your own tracking |
| Domain background | `skills`, whose Skills supply domain-specific context with progressive disclosure |

After the move, the core definition in the Python SDK is short. It goes through the beta namespace on a configured `client` and uses `claude-opus-5-6`, the newest Claude Opus model.

```python
agent = client.beta.agents.create(
    name="Coding Assistant",
    model="claude-opus-5-6",
    system="You are a helpful coding agent.",
    tools=[
        {"type": "agent_toolset_20260401"},
    ],
)
```

Capabilities are declared in fields as well. The `tools` list above contains only the pre-built toolset, but the field combines three kinds of tool: pre-built agent tools, MCP tools and custom tools. If the agent later needs a third-party service exposed through MCP, the server itself is listed in the separate `mcp_servers` field, which holds servers that provide standardized third-party capabilities. A Java or PHP developer writes that field as `mcpServers`, a C# developer as `McpServers`, and a Go developer as `MCPServers`.